Tom looks after IT for a chain of three gyms and keeps a simple inventory of which tool talks to which outside service. The front-desk manager wants to add a plugin to Claude so she can manage the gyms' GoHighLevel chat bots, and Tom needs a name and an address for his list.

The plugin is AI Agents for GoHighLevel, from MakeBox, and its page in the Claude plugin marketplace shows both under "What's included". It comes with a connector, the part that links to an outside service, named Makebox Ghl. That connector connects to this address:

```
mcp.makebox.ai
```

Tom's entry therefore reads Makebox Ghl for the name and `mcp.makebox.ai` for the destination. The other items under "What's included" are the plugin's eight skills, such as `show-ai-agents` and `switch-agent-mode`.